An IT administrator at a game studio is building an inventory page: one row per secret that Claude Code can use against outside services, showing its identifier, what kind it is, its friendly name and which group of settings it sits in.

Each creation of a Claude Code agent proxy credential produces a `ccr_agent_proxy_credential_created` activity (the `CcrAgentProxyCredentialCreated` object) in the Compliance API feed, `GET /v1/compliance/activities`. Its fields map directly to her columns. `credential_id` is the new credential, for example "apc_01HX...". `credential_type` is the kind, with values such as "bearer", "basic", "github_app" or "mtls". `display_name` is the human-readable name, and `profile_id` identifies the agent proxy profile that owns it.

```json
{
  "type": "ccr_agent_proxy_credential_created",
  "credential_id": "apc_01HX...",
  "credential_type": "github_app",
  "display_name": "Build repo app",
  "profile_id": "capp_01HX..."
}
```

The excerpt shows only those fields; the secret itself never appears in the event.